**My MCP server returned an error to Claude's `server/discover` request, yet the span isn't marked `ERROR`. Is the tracing broken?**

It is working as designed. The Claude API emits an OpenTelemetry MCP client span for each request or notification that it sends to an MCP server through the MCP connector. A span's status is normally `OK` when the step completed, `ERROR` when it failed, and unset when it stopped without completing or failing.

`server/discover` has a special rule. When the API goes on to connect with `initialize` instead, the `server/discover` span's status is unset, even if your server answered that request with an error.